A site reliability engineer keeps an `.envrc` in each infrastructure folder and has been telling Claude Code to export the right values by hand after every directory change, because Claude's Bash tool ignores what direnv does in her shell. Two hooks (shell commands run on lifecycle events) in `~/.claude/settings.json` replace that habit:

```json
{
  "hooks": {
    "SessionStart": [
      {
        "matcher": "startup|resume|clear|fork",
        "hooks": [
          { "type": "command", "command": "direnv export bash > \"$CLAUDE_ENV_FILE\"" }
        ]
      }
    ],
    "CwdChanged": [
      {
        "hooks": [
          { "type": "command", "command": "direnv export bash > \"$CLAUDE_ENV_FILE\"" }
        ]
      }
    ]
  }
}
```

The `CwdChanged` entry has no matcher. Claude Code runs `CLAUDE_ENV_FILE` as a preamble before each Bash command. She must also run `direnv allow` once in every directory containing an `.envrc`, which permits direnv to load it. Someone using devbox or nix substitutes `devbox shellenv` or `devbox global shellenv` for `direnv export bash`.